The customer has something to receive, too, when a platform repairs a bucket whose activation was refused following the deletion of that customer's user profile. For Enterprise Frontier Safeguards (EFS) on Claude Platform, the repair means removing the old registration, picking a new bucket name, and registering once more with the user profile that the customer has now. After that, the customer needs a new file and new commands, which the platform takes from **Finish setup**.